**Prompt review: a Claude support ticket classifier**

A developer submitted this excerpt of a classification prompt, sent to `claude-haiku-5-5` through the Claude API. An intent is the category of request that a ticket is routed by.

```text
You will be acting as a customer support ticket classification system.
Intents: Order Status, Refund Requests, Payment Processing, Product Information.
The summary should be enclosed in <summary> tags and the intent in <intent> tags. Return only the summary and the intent.
```

**Comment 1: no examples of indirect wording.** A message like "I've been waiting for my package for over two weeks now" might really ask for order status. Please add real customer messages of this kind, labeled with the intent beneath them. If Refund Requests and Payment Processing prove hard to separate, describe what sets each apart so the distinction can be applied to further tickets.

**Comment 2: nothing about sentiment.** With a dissatisfied customer, the model might address the feeling ahead of the actual problem. State when sentiment counts. If it never should, this wording fits: "Ignore all customer emotions. Focus only on analyzing the intent of the customer's request and what information the customer might be asking for."

**Comment 3: no ranking of intents.** A ticket that mentions both a late order and a failed payment leaves the primary concern unclear. Clarify which intents take priority so the model can rank what it extracts.

**Comment 4: examples may outgrow the prompt.** Examples are the most effective way to improve performance, but if requests are highly variable, enough of them may not fit. In that case, use a vector database to search an example dataset by similarity and retrieve the most relevant ones per ticket.